# Troubleshooting Claude Tag numbers in List User Activity

These entries concern `claude_tag_metrics`, the object that reports Claude Tag activity in Slack on rows returned by `GET /v1/organizations/analytics/users`. That Claude API endpoint, List User Activity, serves Claude Enterprise organizations and needs a key with the `read:analytics` scope.

**The message count is far below what the person posts in Slack.** The field `active_message_count` is not a tally of all Slack traffic. Four kinds of message qualify because they make a user active: @-mentions, direct messages, asks in group direct messages, and thread posts that Claude answered. Everything else the person writes in Slack is left out.

**The value is null.** Two causes are possible. Claude Tag data may have been unreadable for the request, which produces null regardless of filters. If the data could be read, a row that is not filtered by project is null when none of the days it covers was measured.

**The value is 0 after adding a project filter.** This is expected. When Claude Tag data is readable, a row filtered by project reports `active_message_count` as 0, so that zero is no evidence that the member ignored Claude Tag.

**The object is missing.** Among the per-product objects on a row (`chat_metrics`, `cowork_metrics`, `claude_code_metrics`, `office_metrics`, `science_metrics`, `design_metrics` and `chat_cowork_unified_metrics` with its `chat` and `sessions` parts), `claude_tag_metrics` is an optional one. Deployments that do not offer Claude Tag reporting omit it.

**The rows do not sum to the `/summaries` Claude Tag counts.** Rows cover only users who have linked a Claude account. Activity from unlinked Slack users appears only in the `/summaries` counts.